**Q: If I bring in an extra directory with `--add-dir`, Claude Code picks up the skills stored there on its own, correct?**

Correct, as of Claude Code 2.1.32. That release began automatically loading skills defined in `.claude/skills/` within additional directories, meaning the ones added with the `--add-dir` flag.

Version 2.1.32 also changed how much skill text fits. The skill character budget, which limits how much of the skill descriptions is visible before truncation, now scales with the context window and is set at 2% of context. Users with larger context windows can therefore see more skill descriptions without truncation.